Priya, a paralegal, has unzipped a folder of legal plugins and has Claude open in her terminal. She does not know the folder's exact location on disk and worries about mistyping it.

She can skip the typing. The folder is `claude-for-legal`, from Anthropic's repository anthropics/claude-for-legal, and it has to be added to Claude Code as a marketplace, the place that plugins are then installed from. The repository's QUICKSTART.md says to type `/plugin marketplace add ` with a space at the end, drag the unzipped `claude-for-legal` folder onto the terminal window, and press Enter. Dragging the folder fills in the path.

Typing the full path works too:

```
/plugin marketplace add /Users/you/Desktop/claude-for-legal
```

Once the Claude for Legal marketplace is added, Priya can move on to installing the plugin that matches her work.